Rafael, a data analyst, opens a fresh Claude Code session and pastes an enormous export of sales records as his very first message. It is rejected as too long. He remembers that long chats can be shortened, so he expects the same remedy to work here.

It doesn't, because Claude Code cannot compact a conversation that is a single exchange. Compaction is the shortening step that `/compact` runs, and a one-exchange conversation is a case it can't handle. Claude Code says so with either of these request errors:

```
Prompt is too long · this conversation is a single exchange
A single-exchange conversation cannot be compacted
```

When Rafael sees either wording, he knows that running `/compact` is not the way out. The messages apply to the Claude Code CLI, the Desktop app and cloud sessions.